# Worked example: bringing Claude Code to an engineering team

Priya leads a team that is about to start using Claude Code. She has three things to settle: what people learn from, how risky changes get handled, and how the tool is governed.

**Learning material.** She points the team to the Claude Code prompt library, a set of prompts to copy and adapt. A colleague asks where the prompts come from. They are built on patterns from four resources that Anthropic has published: Common workflows, Best practices, "How Anthropic teams use Claude Code", and the Scaling agentic coding guide. Two engineers would rather see those patterns demonstrated, so Priya sends them to Claude Code in Action, the free video course hosted on Claude Academy (academy.claude.com).

**Risky changes.** The team's first large job is adding multi-currency support to the payment module. Priya asks that larger or riskier changes like this one go through plan mode, because plan mode in Claude Code shows the file list before anything is edited. The prompt library also has a planning prompt that fits the job:

```text
plan how to refactor the payment module to support multiple currencies. list the files you would change, but don't edit anything yet
```

The engineer reads the list of files before letting the refactor proceed.

**Governance and billing.** Since this rollout covers a whole team, Priya turns to Claude Code administration, the place for managed settings and policy. She also checks the costs and usage material to see how the work is billed on her team's plan.